# Decision guide: will a developer's `BETA_TRACING_ENDPOINT` survive in Claude Code?

Detailed beta tracing changes the path that Claude Code's telemetry takes. While it is active, logs and traces are exported to `BETA_TRACING_ENDPOINT` and bypass the usual logs and traces exporters. An administrator who controls OpenTelemetry destinations through managed settings therefore needs to know when a developer's value for that variable is honored. This guide covers v2.1.251 or later and excludes sessions that export to the Enterprise Admin Console's collector.

The test is whether a managed setting decides where logs or traces go.

| What managed settings contain | Developer-set `BETA_TRACING_ENDPOINT` |
| - | - |
| A generic endpoint or credential, such as `OTEL_EXPORTER_OTLP_ENDPOINT` | Removed |
| A logs or traces endpoint or credential, such as `OTEL_EXPORTER_OTLP_LOGS_ENDPOINT` | Removed |
| An `otelHeadersHelper` | Removed |
| Only a metrics endpoint or credential | Kept |

**If you manage only metrics.** You can route one signal, meaning one kind of telemetry, to its own collector by putting its per-signal variable in managed settings. A managed metrics credential such as `OTEL_EXPORTER_OTLP_METRICS_HEADERS` makes Claude Code drop the developer's metrics endpoint, but it leaves their `BETA_TRACING_ENDPOINT` in place.

**If you want control over logs and traces.** Manage a generic, logs, or traces endpoint or credential, and the developer's beta endpoint is removed.

**If signals must also stay switched on.** Locking a destination does not lock the exporter selectors. Developer-set `OTEL_METRICS_EXPORTER`, `OTEL_LOGS_EXPORTER`, and beta `OTEL_TRACES_EXPORTER` values are kept, so a developer can disable a signal or choose the console exporter until you set those selectors in managed settings.